Yesterday a small strip of controls hovered over whatever Omar selected in his real estate brochure. Today it's missing, and he would also like to reach it without touching the trackpad.

That strip is the toolbar that floats over a selection in Claude Design. It is there only while the properties panel is closed, so an open panel explains its absence. Cmd+\ (Ctrl+\ on Windows) opens and closes that panel.

With something selected and the panel closed, Omar presses F6, which moves between the editor's areas and stops at the toolbar. Inside it, the arrow keys move between controls, and Tab reaches each control too. Home and End jump to the first and last control. Escape takes him back to the canvas with his selection kept.